**`GET /files/{fileId}/comments` in the Google Drive API v3**

`GET /files/{fileId}/comments` lists the comments on a file. Its `fields` param, which selects the response fields, must name comment subfields:

```
GET /files/{fileId}/comments?fields=comments(id,content,author,resolved,replies)
```

The call also accepts `pageSize`, `pageToken`, `includeDeleted` and `startModifiedTime`. The google-drive-api skill in Anthropic's claude-tag-plugins repository warns that comment endpoints have no default field set, so an explicit `fields=` param is required on them.